The client letter template in the `status` skill of Anthropic's legal-clinic plugin (repository anthropics/claude-for-legal) closes with a sign-off from the student that names the supervising attorney:

```markdown
[Student name]
Law Student, Certified Legal Intern
Under the supervision of [Supervising Attorney]
[Clinic name]
```

The skill also says to check the jurisdiction's student practice rule for required law-student sign-off language, because some jurisdictions require specific forms.